**Q: Users of my Python Agent SDK tool are tired of approving the same shell command every session. Can an approval be remembered?**

Yes, through the `suggestions` field of `ToolPermissionContext`, the context passed to your `can_use_tool` callback. It is a `list[PermissionUpdate]` of permission update suggestions from the CLI. A Bash prompt can include a suggestion whose destination is `localSettings`. Return that suggestion in `updated_permissions`, and the rule is written to `.claude/settings.local.json`, where it persists across sessions.

```python
# Inside can_use_tool, after the user chooses to remember the approval
keep = [s for s in context.suggestions if s.destination == "localSettings"]
return PermissionResultAllow(updated_permissions=keep)
```

There is one exception: when `context.auto_mode_unchecked` is `True` (Python Agent SDK 0.2.194 or later), Claude Code drops any `updated_permissions` you return.